Running the JavaScript test suite is the one shell task that Mei, a frontend engineer, wants the assistant on her pull requests to do without asking. She wonders whether to switch on every tool at once to save trouble later.

For the Claude Code GitHub Action (anthropics/claude-code-action), the FAQ recommends the narrower route: be specific with tool permissions and enable only what is necessary via `claude_args`, the action's input that carries options such as `--allowedTools`. The FAQ's example allows npm and git commands without asking through `"Bash(npm:*),Bash(git:*)"`. Mei needs only npm, so she keeps that entry alone:

```yaml
claude_args: |
  --allowedTools "Bash(npm:*)"
```

The same mechanism covers the two MCP servers that the action configures automatically, the GitHub MCP server and the file operations server. Their tools still have to be allowed explicitly with `--allowedTools`.